**The `try/except` around session turns**

A `try/except Exception` block surrounds the work in both `start_analysis`, which opens a Claude Managed Agents session, and `continue_session`, which sends follow-up turns, in the Claude Cookbook's Slack data analyst bot. When either Python function hits an error, the handler reports it in the Slack thread through `app.client.chat_postMessage`, giving the exception's class name and message. `relay_stream` below is the bot's function for posting session events to Slack.

```python
def continue_session(session_id: str, channel: str, thread_ts: str, text: str) -> None:
    try:
        client.beta.sessions.events.send(
            session_id,
            events=[{"type": "user.message", "content": [{"type": "text", "text": text}]}],
        )
        relay_stream(session_id, channel, thread_ts)
    except Exception as e:
        app.client.chat_postMessage(
            channel=channel, thread_ts=thread_ts, text=f"Analysis failed: {type(e).__name__}: {e}"
        )
```